**Q: Odd one: sessions on our self-hosted Claude Managed Agents server run with no repo, yet my client reports nothing wrong. Surely a missing repository would raise an error?**

Check how your worker starts. If it launches without `cma-with-repositories`, the session runs with no repository and your client gets no error, which matches what you see.

`cma-with-repositories` is the script that clones one session's repositories. In a custom sandbox image, copy `image-build/with-repositories.sh` from the release archive to `/usr/local/bin/cma-with-repositories`, make it executable, and put it ahead of the worker together with the egress helper:

```text
cma-with-egress cma-with-repositories ant beta:worker run ...
```

An image that runs the archive's `kubernetes/sandbox/worker.sh` already starts the worker this way.